Suppose a store's return window grows from 30 days to 45 and its support chatbot needs to know, or leadership wants a weekly support report. A user might also want today's leads sorted into hot, warm and cold, or the week's unanswered questions found and the top ones turned into Q&A entries. Each of these four tasks appears as an example request to Claude in the marketplace listing for the Chatbase plugin, Chatbase's official MCP server.